Priya maintains her company's in-house HTTP wrapper for outside services. She is adding a function that pulls a stored file's contents from the Claude API, and she needs to decide which header arguments the function should expose and which may be left blank.

Her function wraps Download File in the beta Files API, `GET /v1/files/{file_id}/content`. The endpoint defines three headers, all optional:

- `anthropic-version`, a string. Example requests send `2026-10-21`.
- `anthropic-beta`, an array of AnthropicBeta values.
- `anthropic-workspace-id`, a string. The Claude Platform on AWS example request sets it to the workspace ID.

Priya can therefore give each of the three a default of "not sent". Authentication is separate from these three: against api.anthropic.com, the example request carries the API key as `Authorization: Bearer $ANTHROPIC_API_KEY`.